**Decision guide: choosing a Microsoft Ads Optimizer skill**

Microsoft Ads Optimizer is the Automations.app plugin in the Claude marketplace for Microsoft Advertising (Bing Ads). The questions below lead to four of its skills, each described as its listing presents it.

**Is the concern the wording of an ad or the page behind it?**
Choose `microsoft-ads-ad-copy`. It drafts headlines and descriptions for Bing Search responsive ads. It also reviews landing pages on three points: message match, mobile usability and conversion clarity.

**Is there doubt about conversion tracking?**
The fit is `microsoft-ads-conversion-qa`. Its audit covers Microsoft Ads Universal Event Tracking (UET), conversion goals, Microsoft Click ID (MSCLKID), CAPI (Conversions API) and readiness for offline conversions.

**Are budgets or bid targets in question?**
Use `microsoft-ads-budget-bidding`, which spends no money while it evaluates budgets, automated bidding, marginal efficiency, target CPA (cost per acquisition) and target ROAS (return on ad spend).

**Does an idea need a controlled test?**
That is the job of `microsoft-ads-experiments`. It designs controlled Microsoft Advertising experiments on bidding, messaging, landing pages or targeting, and it launches no campaign in doing so.

Some topics belong to more than one skill. For landing pages, `microsoft-ads-ad-copy` provides a review and `microsoft-ads-experiments` provides a test design. Bidding splits in a similar way, with evaluation in `microsoft-ads-budget-bidding` and test design in `microsoft-ads-experiments`.